**Tool results accepted during `running`, in any order**

A `user.custom_tool_result` or `user.tool_confirmation` can be sent while a Claude Managed Agents session with async tools is still `running`, and the answers need not follow the order in which the calls arrived. If call B finishes before call A, the client may send B's result first. The client should not hold answers while it waits for further calls, because the server can keep a call back until others have been answered.